Two friends making a trivia-night app own no servers and would like to keep it that way. They want an agent that runs commands and edits question files, and they assume they must first rent a machine for it to work on.

They don't. The default for Claude Managed Agents is cloud sandboxes, where Anthropic hosts every part:

- **Sandboxes:** the containers, VMs, or other isolated workspaces where an agent's tools run commands and work on files.
- **The service:** the API, the agent loop, and the storage for agents, sessions, and session history.
- **The model.**

The question files get edited inside a sandbox that Anthropic runs. The other two options shift hosting to the customer: self-hosted sandboxes move the sandboxes, and self-hosted Managed Agents moves the sandboxes and the service. With no wish to host anything, the friends can stay on the default.